A network engineer at a shipping firm watches the proxy dashboard. Sign-in and connection tests from Claude Desktop on 3P show up there, but the requests that sessions send to the model never do.

The two come from different parts of the product. The app window follows the operating system's proxy settings on each request. The agent, which is the Claude Code engine that the app runs for sessions, does not read those settings. At session start, the app asks the OS which proxy applies to the inference endpoint and hands that answer over. When the OS, or its PAC (proxy auto-configuration) script, answers `DIRECT` or names only a SOCKS proxy for that endpoint, the agent can connect directly while the app stays proxied.

She searches `main.log` for a `Skipping SOCKS proxy entry` line. Then she either changes the PAC rule for the inference host or pins `egressProxyUrl`.